**`skills`, `plugins` and `--max-budget-usd` in the Claude Agent SDK for TypeScript**

`skills`, `plugins` and `--max-budget-usd` entered the Claude Agent SDK for TypeScript in three separate 0.1.x versions. Version 0.1.25 added the `skills` field to `SDKSystemMessage`, where it held a list of available skills. Version 0.1.27 added the `plugins` field to `Options`. Version 0.1.30 followed with the `--max-budget-usd` flag.